**Administrator's briefing: Claude Code 2.1.334 (December 1, 2026)**

**Claude apps gateway.** Two changes affected operators. First, the gateway began checking managed MCP servers at startup and warned if one contained a `${...}` placeholder that Claude Code would send as written. Second, its logs became quieter. An outage of Postgres or an upstream produced fewer warnings, and a client that disconnected before the reply started produced none. The audit rows of some refused requests gained the model; this did not cover every refusal.

**Claude Code on the web.** In admin settings, the environments in the Default environment list were sorted under two headings, Anthropic-hosted and Self-hosted. The admin details of a self-hosted environment let any session row open to show the session's ID and any runner. When an admin revoked a self-hosted session's token or a runner's token, a message said that the token was revoked.

**Claude Tag.** Adding plugins and skills to a Slack channel or a Slack workspace in Claude Tag admin settings became broader. Owners and some admins could search the rest of the organization's library from there. The search was not reported for all admins.

**Code Review.** The Repositories table in Code Review settings started displaying the review level for repositories that were reviewed through their GitHub organization. The table also opened to the repositories you add.

Where to look, by question:

- Literal placeholder in an MCP server: gateway startup warnings.
- Model of a refused request: gateway audit rows, for some refusals.
- ID of a self-hosted session: the environment's admin details.
- Review level of a repository: Code Review settings.